**Why would self-hosted Claude Managed Agents turn down a vault credential holding OAuth tokens for an MCP server? Also, which credential type am I meant to pick?**

The type is `mcp_oauth`. That vault credential holds the tokens of a Model Context Protocol (MCP) server that authenticates with OAuth.

A refusal points to storage. The self-hosted server accepts an `mcp_oauth` credential only when it can store it encrypted, which takes either an encryption key or a secret manager. One of the two is enough, and with neither in place the credential is rejected. Kubernetes and Docker Compose installs set the encryption key as part of the install, so they already meet the requirement.

Refreshing the tokens later has its own condition: the token endpoint's exact hostname must be in `mcp.allowed_hostnames`.